**Is there a real server I can study that serves skills over MCP?**

Look at the GitHub MCP Server. SEP-2640, the Model Context Protocol (MCP) Skills Extension created on 2026-04-23, names it as the prototype server implementation, in pull request github/github-mcp-server#3046 (https://github.com/github/github-mcp-server/pull/3046). It is the only prototype server that the proposal lists.

For context while you read it: under this extension a skill is a directory of files, minimally a `SKILL.md`, and each file is exposed as an MCP resource, conventionally under `skill://`. Every server that declares the extension implements `skills/list` and `skills/get`. Treat the pull request as a prototype. The SEP is Final, and the current MCP specification is the authority on requirements.